At a video-game studio, the brand protection lead handles routine removal requests herself, but a lawsuit needs the chief executive. The studio's counsel wants those lines drawn clearly while configuring the ip-legal plugin from the anthropics/claude-for-legal repository.

The cold-start interview asks, in one batch, who signs off on four actions before they go out. The first is an ordinary DMCA takedown, which the interview notes is "often delegated to counsel or brand protection." The second is a soft letter, the third a cease-and-desist, and the fourth filing suit, where it suggests the GC, CEO or a business sponsor as possible approvers. These answers feed /cd and /takedown: a drafted letter is run through the named approver and waits for sign-off. They are recorded in the `## Enforcement posture` section of the practice profile, using the approval table in the template.